Requests from a news-digest app reach Claude through a provider that can fall back or reroute when capacity is short. The developer is comparing two Claude models and wants certainty that each column of scores came from the model named at its top.

The name sent in the request is not proof. The harness should read the `model` field from the API response, first on a smoke case (a quick trial before the real run), and then assert it on every call.

One kind of difference is acceptable: documented alias-to-snapshot resolution, where the alias that was requested resolves to its specific snapshot. Anything beyond that, such as a provider fallback or a capacity reroute, should fail the attempt loudly. The attempt is logged as a served-model mismatch in `errors.jsonl`, the file for harness failures, and stays out of the scored results.